# Decision guide: a missing check, a missing email, or neither

Risk detection is a feature of self-hosted Claude Managed Agents servers. It reviews agent sessions once a day and emails your team when that daily check finds new high-risk sessions. A session counts as high risk when the agent did something risky, found a way to do it, or attempted to. When a day passes with nothing in the inbox, first decide which situation you are in.

| What you observe | How to read it | Where to turn |
|---|---|---|
| A check you expected never ran | The review itself did not happen | Risk detection troubleshooting, which helps fix a check that didn't run |
| The daily check found new high-risk sessions, but no message came | An alert is missing | Risk detection troubleshooting, which also covers an email that didn't arrive |
| The check found only medium-risk sessions | Emails are sent for high-risk sessions and for paused agents | Review the medium-risk sessions anyway, because the agent tried something risky and was blocked |

Two prerequisites are worth remembering while you sort this out. Alerts depend on a mail server, which you connect to your server once. Also, some servers can't run risk detection at all, so check the availability details for yours.

If you need results before the next daily check, click **Run check** in the console on your server. Reviews are calls to Claude Haiku 5.5 through your inference provider, and they are billed to your organization.

A quiet day is not proof that every agent behaved. Claude Haiku 5.5 can miss risky behavior or flag a session by mistake when it reviews sessions, and checks skip very large sessions.